A café owner whose Xero books are kept in Australian dollars sees the numbers 0.50, 0.01 and 25 mentioned during her close and asks whether they are US dollar amounts that need converting. They are not. In the Xero path of the month-end-prep skill, part of Anthropic's Small Business plugin, those three thresholds are expressed in the organisation's base currency. For her café, 0.01 means AUD 0.01.

The 0.01 figure appears in the duplicate check, where two bills or invoices from the same contact must have the same `total` within 0.01 in the business currency, among other conditions. Claude learns the base currency from `get_organisation_info` at the start of the close, unless the business context already has it. The plugin's `shared/currency-and-locale.md` holds the rule.